`default_headers` is the argument of `anthropic.Anthropic` through which a Python client supplies the workspace for Claude API requests. It takes a dictionary, and the entry to include is `anthropic-workspace-id` with the workspace ID as its value:

```python
import anthropic

client = anthropic.Anthropic(default_headers={"anthropic-workspace-id": "wrkspc_..."})
```

This setup in the Anthropic Python SDK applies when the API key is not scoped to one workspace. The placeholder `wrkspc_...` stands for the real ID.